**Finding a Claude Code marketplace's origin and cache location in a script**

Scripts can read plugin marketplace details from a JSON array of objects whose fields are all strings. Check `source` first: `github` entries carry `repo`, `git` and `url` entries carry `url`, `directory` and `file` entries carry `path`, and `claudeai` is the sixth possible value. A pinned branch, tag, or commit SHA appears as `ref`, only on pinned `github` and `git` entries. `name` identifies the marketplace, while `installLocation` tells you where Claude Code cached it. This command produces the array:

```bash
claude plugin marketplace list --json
```